**Q: The Google Analytics Skills – Automations.app plugin is marked "Verified" in the Claude marketplace. As I understand it, that label is about who the developer is. Have I got that right?**

You have. Verified is a developer tier, and verified plugins come from developers whose identity Anthropic has verified. For this plugin the developer is Automations.app, which is shown as the maker. Besides the Verified tier, the marketplace listing for Google Analytics Skills – Automations.app places the plugin in three categories: Data, APIs and Databases. The plugin itself is a set of 12 skills for Google Analytics 4 (GA4).